Shift handover notes at a bottling plant are tidied up by a Java service that calls Claude through the factory's proxy. The proxy checks `X-Api-Key`, its vendor has no update planned, and it began refusing calls after an SDK upgrade even though the builder still receives the right key through `apiKey`.

With the Anthropic Java SDK for API version `2026-10-21`, `apiKey` on the `AnthropicOkHttpClient` builder sends the key as `Authorization: Bearer <key>`, which this proxy doesn't read. The solution is to drop the `apiKey` call and set the header directly with `putHeader`:

```java
AnthropicClient client = AnthropicOkHttpClient.builder()
    .putHeader("X-Api-Key", apiKey)
    .build();
```

`putHeader` replaces `apiKey` here instead of joining it. The proxy finds the key where it expects it, and the Claude API accepts a key in `X-Api-Key` as well as in `Authorization`.